**Q: Apart from Claude and Bedrock, what else does Anthropic point financial firms to for building agents on AWS?**

Four things. Anthropic's financial services guide to building autonomous AI agents lists these services and solutions, alongside Claude and Amazon Bedrock, as supporting agentic development on AWS:

- Anthropic's Financial Analysis Solution (FAS), for building custom financial services agents
- The Model Context Protocol (MCP), for giving agents secure access to relevant data and tools
- The Strands Agents SDK, for building and running agents with minimal code
- Amazon Bedrock AgentCore, for deploying and operating agents at scale

The guide presents each one with its own job, from building an agent through connecting it to data and running it.